**Seeing what arrived while you were scrolled up**

A label like `3 new messages` near the lower edge of the Claude Code transcript tells you how much output came in while you were reading further up. It appears in fullscreen rendering (research preview), where scrolling up pauses auto-follow, the tracking of new output. There are three ways to start following again: scroll down to the end, press `Ctrl+End` on a keyboard that can send it (a Mac keyboard can't), or click the control that carries the count, which is the floating `Jump to bottom` button.